Why does a feature like Claude Managed Agents webhooks name a required header, `managed-agents-2026-04-01`? Webhooks are still in beta, and the Claude API has a mechanism for reaching experimental features and new model capabilities before they join the standard API. Granting that access is the purpose of the mechanism, which is called a beta header.